**My session's file list has my input CSV in it. Is that a bug?**

*I'm running the Claude Cookbook data analyst agent on Claude Managed Agents in Python. I listed the session's files expecting only the report, but `sales_data.csv` showed up too.*

That is expected. In this cookbook (published April 8, 2026), a Files API list scoped to a session returns the input file mounted into the session along with whatever the agent wrote to `/mnt/session/outputs/`:

```python
outputs = client.beta.files.list(scope_id=session.id, betas=["managed-agents-2026-04-01"])
for f in outputs.data:
    print(f.filename, f.size_bytes)
```

The sample run printed `report.html 53728` and `sales_data.csv 2833`. Because both appear, choose the file you want by matching its `filename` instead of assuming the list holds one item. The Files API is a separate beta feature, and `scope_id` needs the Managed Agents beta header shown above.